**`Memories.List` for Bedrock memory stores (Anthropic Go SDK, beta)**

`client.Beta.Bedrock.MemoryStores.Memories.List` lists the memories of one Bedrock memory store. In the Anthropic Go SDK this beta method calls `GET /v1/memory_stores/{memory_store_id}/memories`. It accepts a context, the store ID string and an `anthropic.BetaBedrockMemoryStoreMemoryListParams`. The result is cursor-paginated: a `*pagination.PageCursor` whose element type is `anthropic.BetaManagedAgentsMemoryListItemUnion`, returned with an `error`.

```go
client.Beta.Bedrock.MemoryStores.Memories.List(
    ctx context.Context,
    memoryStoreID string,
    params anthropic.BetaBedrockMemoryStoreMemoryListParams,
) (*pagination.PageCursor[anthropic.BetaManagedAgentsMemoryListItemUnion], error)
```